A ski-resort guest app has a Java class called `LiftSvcImpl` that Claude can call as a tool. By default its tool name becomes `lift_svc_impl`, and nothing in the schema explains its purpose. Other modules depend on the class name, so renaming it is awkward.

Two class-level annotations in the Anthropic Java SDK solve this. `@JsonClassDescription` adds a description of when and how the tool should be used. `@JsonTypeName` overrides the name, which otherwise is the simple class name converted to snake case; the SDK uses the annotation's value as written.

```java
@JsonTypeName("check_lift_status")
@JsonClassDescription("Check whether a ski lift is running when a guest asks about it")
static class LiftSvcImpl {

    public String liftName;
}
```

Register it with `.addTool(LiftSvcImpl.class)` on the beta `MessageCreateParams` builder. Claude's tool calls then carry `check_lift_status`, and `toolUseBlock.name()` returns that value.